Six areas of accounting method are packaged as skills in one Anthropic plugin. Journal entry preparation falls under `journal-entry-prep`, reconciliation methodology under `reconciliation`, and statement formats under `financial-statements`. Variance decomposition belongs to `variance-analysis`, the month-end close checklist to `close-management`, and SOX 404 control testing methodology to `audit-support`. All six ship in the Finance & Accounting plugin, found in the GitHub repository anthropics/knowledge-work-plugins.